**Reading the signals: a troubleshooting reference for the Daytona quickstart**

The Daytona demo in anthropics/claude-quickstarts starts one Daytona sandbox per managed-agent session from a webhook app served by uvicorn. Its messages mean the following.

**`[webhook] work=... session=... sandbox=... (created)`** appears in uvicorn's output after a test session is created with `ant beta:sessions create`, passing `--agent`, `--environment-id` and an `--initial-event` of type `user.message`. This is the line a working test produces.

**`failed to download skill`** is logged by the runner inside the sandbox. It is expected under the default configuration: the skills API takes only the environment key, and the sandbox does not hold that key. The runner carries on.

**`REFUSED`** means that a work item came without a per-session secret, which some environments do not issue, and that the webhook force-stopped it. Exporting `ALLOW_ENVIRONMENT_KEY_IN_SANDBOX=true` on the host lets the item run with the environment key inside the sandbox, and skill downloads return as well. According to the README, this is suitable only when all sessions in the environment trust each other.

**A 503 response** goes to a retry that arrives while the original delivery is still draining the queue. The app remembers event IDs in process memory, keeping "handled" and "in flight" separate, and it processes from scratch the retry of a delivery that raised.

**A retry on a different worker** can happen when several workers run. Nothing depends on the deduplication, since the server claims a work item atomically and a session's sandbox is get-or-create.